Rosa manages bookings for a small event venue. Every afternoon she copies details from a supplier's website into a chat with Claude, reads the answer, then goes back to the site and clicks through the pages herself. She wants help on the website itself.

Claude in Chrome fits this need. It is a browser extension for Google Chrome, available on paid plans, that lets Claude read, click, and navigate websites alongside her. She can launch a task from three places: the side panel in her Chrome browser, Claude Cowork, or Claude Code.

One warning applies before she starts. The extension lets Claude interact directly with websites on her behalf. It is enhanced with Anthropic's safety classifiers, but it is still risky, and Anthropic asks users to review its article "Use Claude in Chrome safely" before use.